One linen apron outsells everything else in a seamstress's Etsy shop, and she would like that single product to be found by shoppers in Germany and France. She suspects that a word-for-word conversion of her English keywords would not match what those shoppers type into the search box.

For one product and several target languages, the Translate Listings for Etsy plugin in the Claude marketplace offers the skill `translate-listing`. It translates an Etsy listing into one or more languages, covering the title, the description and 13 tags, the keywords attached to the listing. According to the skill's description, these are "written the way buyers in that language search," which is the point the seamstress was worried about. The skill is meant for cases such as a seller asking to translate a listing, so she can ask for the apron in German and French together.